A localization lead wants her TypeScript Agent SDK agent to collect every translation key used in a web app. She needs only the keys, without the long lines of code around them.

`Grep`, the built-in search tool built on ripgrep with regex support, handles this. Its `"-o"` flag prints only the matched part of each line, and it requires `output_mode: "content"`.

```json
{
  "pattern": "i18n\\.[a-z_.]+",
  "path": "src",
  "output_mode": "content",
  "-o": true
}
```

In `GrepInput`, only `pattern` is required. The optional fields are:

- Strings: `path`, `glob`, `type`
- `output_mode`: `"content"`, `"files_with_matches"` or `"count"`
- Booleans: `"-i"`, `"-o"`, `"-n"`, `multiline`
- Numbers: `"-B"`, `"-A"`, `"-C"`, `context`, `head_limit`, `offset`

The dashed names are literal keys, so they need quotes in TypeScript. The booleans take `true` or `false`, while `"-A"`, `"-B"` and `"-C"` take numbers.